A privacy counsel at a software company wants to edit his regulatory alert settings but cannot remember the exact command or what he should type after it.

He does not need special phrasing. In Anthropic's claude-for-legal repository, the regulatory-legal plugin's customize skill is described as the one to use when a user says "change my [thing]", "add a regulator", "update my watchlist", "edit my threshold" or "customize". Those requests all mean adjusting an existing regulatory practice profile.

If he runs the command directly, `/regulatory-legal:customize` takes an argument. Its hint reads `[section name, or describe what you want to change]`, so he can name a section of the profile, such as the policy library, or describe the change in his own words.